**What can block a model choice in Claude Code**

Picking a model in Claude Code can fail because something has been set up to prevent it. One possible blocker is a PreModelSwitch hook, a hook able to block a model switch, which yields `Model switch ... blocked by a PreModelSwitch hook`. The other is the user's organization, whose settings can restrict which models are selectable. Claude Code classes all of these as request errors, and the organization case has two wordings: `Model ... is not available. Your organization restricts model selection.` and `Model ... is restricted by your organization's settings`.